**A slow model list at launch**

A wait of up to 30 seconds for the model list when Claude Desktop on third-party (3P) starts can come from an LLM gateway that accepts a request and never answers it. That 30-second limit applies to version 19.56994.0 and later, while older versions wait at most 10 seconds. A gateway that returns an error causes no such delay, because the app switches to the configured `inferenceModels` list right away. The request in both cases is the model discovery call to `/v1/models`.